A financial adviser named Tom is comfortable discussing markets but does not write code. He wants to ask about an instrument in ordinary sentences and have the data and the calculation arrive in the same chat.

The LSEG Connector, from London Stock Exchange Group, addresses that need. Its Claude marketplace listing says that it integrates "institutional-grade market data, analytics, and valuation tools directly into conversational AI workflows". The listing names three things that users can then do through natural language interactions: access deep market insights, perform complex calculations and analyze financial instruments.

For Tom, the relevant point is that natural language is the stated way of working, so his questions stay in plain words. He finds the connector listed as "LSEG" in the Claude marketplace on claude.com and adds it with the "Add to Claude" option.